**Q: Our webhook endpoint was down for a while and the MCP server stopped POSTing. `deliveryStatus` showed `active: false`. Is there a resume call?**

The ordinary refresh does it. Under SEP-3415, the MCP Events Extension proposal created 2026-10-05, `active: false` in `deliveryStatus` means that webhook delivery was suspended because of repeated failures. A successful `events/subscribe` call against the existing subscription key (same principal, `delivery.url`, `name` and `arguments`) is the client's liveness signal. It sets `active` to `true`, and the server resumes retrying pending events.

Once your endpoint is healthy, send that refresh with your last persisted `cursor`. If the subscription expired in the meantime, the server creates a fresh one using that cursor. This reactivation is one reason clients with no-expiry subscriptions SHOULD still refresh occasionally.